**Pre-launch checklist: prompt caching for a Claude agent that calls tools**

Run through these items before shipping a Messages API agent that uses explicit cache breakpoints, meaning blocks marked with `"cache_control": {"type": "ephemeral"}`.

- [ ] **Only the last entry of `tools` carries a marker.** That single marker caches all tool definitions, so marking each tool is unnecessary.

- [ ] **The text block of the final user message carries a marker.** It caches the conversation incrementally, and earlier assistant `tool_use` turns and user `tool_result` turns are part of what it covers.

- [ ] **The conversation marker moves forward on each turn.** Blocks marked on an earlier turn are not marked again. Their cached content is still used: the system finds the longest previously cached sequence of blocks automatically, and a request arriving within 5 minutes reads those blocks and refreshes their lifetime.

- [ ] **Retrieved (RAG) documents have a `system` text block and marker of their own, placed after the instructions block.** In Python, with both variables holding strings:

```python
system = [
    {"type": "text", "text": instructions, "cache_control": {"type": "ephemeral"}},
    {"type": "text", "text": documents, "cache_control": {"type": "ephemeral"}},
]
```

With this order, new documents leave the tools cache and the instructions cache valid.

- [ ] **The team expects a document update to invalidate the conversation segment.** The history comes after the documents, so it is not reused once they change.

- [ ] **Mid-conversation changes are handled for models with preserved thinking.** On those Claude models, a request that edits earlier content can get a 400 error when it sends thinking blocks back. The agent should deliver such changes in a new message.